**`claudeOrganization/invoke` on Google Cloud (Anthropic managed)**

`/locations/global/claudeOrganization/invoke` is the URL segment that precedes the normal Claude API path when the beta Update a Telemetry Destination operation is called on Google Cloud (Anthropic managed). The host is `claude.googleapis.com`, the Google Cloud project comes before the segment, and `/v1/organizations/telemetry_destinations/$DESTINATION_ID` follows it:

```
https://claude.googleapis.com/v1/projects/$ANTHROPIC_GOOGLE_CLOUD_PROJECT/locations/global/claudeOrganization/invoke/v1/organizations/telemetry_destinations/$DESTINATION_ID
```

A POST to this address changes the settings, state or workspace coverage of the OpenTelemetry destination with that ID.